A housing advocate with fifteen years in her community assumes that building AI tools is a job for engineers elsewhere, and that her organization can wait.

Justin Steele, who co-founded the nonprofit fundraising platform Kindora and builds it with Claude Code, disagrees on both counts. He argues that the social impact sector has the most to gain from AI but has been the slowest to engage. On the skill required, he said, "If you have a little bit of computational thinking mindset, you can do this."

In Anthropic's case study, Steele describes the moment as urgent and sees a unique opportunity for people who understand their problem space and their communities. "The people who are closest to the problem have the best solutions," he said. "This window won't be open forever."